The macOS Meeting SDK architecture guide in the partner-built Zoom plugin, part of anthropics/knowledge-work-plugins, splits a macOS app into four layers: an app shell, a meeting coordinator (the join/start state machine), an SDK service/controller layer and a backend signing/token service. It gives three reasons for the split. According to the guide, the design isolates security logic from the desktop client, makes controller/delegate ordering explicit, and reduces the blast radius of upgrade regressions.